# Worked example: four sessions reach the lifetime limit

An operator runs a Claude Code self-hosted environment (public beta, Team and Enterprise plans). The runners, which host cloud sessions inside the operator's network, are on v2.1.260 or later and start with `--kill-session-after-min 480`, a backstop for runaway sessions. Four sessions reach the 8-hour mark. None is terminated at that moment, because each gets a grace window. The operator hasn't set `SELF_HOSTED_RUNNER_MAX_LIFETIME_GRACE_MS`, so the window is the default 15 minutes.

| Session | State at the limit | What the runner does |
|---|---|---|
| A | Waiting on its user | Releases it |
| B | Turn ended, holding only background tasks | Waits up to 60 seconds for the tasks, then releases it |
| C | Turn running, finishing five minutes later | Waits for the turn to finish, then releases it |
| D | Turn waiting on an MCP server's `elicitation/create` request for the whole window | Terminates it when the window ends |

Session C would also have been released had its turn next paused to wait on its user. Session D loses its running turn's work. A turn waiting on an approval that a non-MCP tool requests while that tool runs can end the same way.

Sessions A, B, and C resume when their users send the next message. Release doesn't preserve the working directory, though. The fresh runner clones the repository again from its starting branch, so anything those sessions hadn't pushed is gone.

On a runner older than v2.1.260, all four sessions would have been terminated at the limit, with the runner waiting at most the grace window for a running turn to finish.